A consultancy deploys the same invoice-parsing agent to customer clusters on several clouds, using self-hosted Claude Managed Agents on Kubernetes. On some clusters the pods refuse to start and log an unfamiliar IP address, and the engineer needs to know what each one is.

When `egress.mode` is `closed` or `gateway`, a sandbox pod's startup checks try these DNS addresses on TCP port 53:

| Address | What it is |
| --- | --- |
| `169.254.20.10` | NodeLocal DNSCache |
| `169.254.169.254` | Google Cloud's DNS |
| `169.254.169.253`, `fd00:ec2::253` | Amazon VPC's DNS |
| `169.254.10.10`, `169.254.10.11` | LocalDNS on Azure Kubernetes Service (AKS) |
| `168.63.129.16` | Azure's DNS |

If a connection succeeds, the sandbox doesn't start, and its `worker` container logs `refusing to start: this pod can still reach` plus the address. Matching that address to the table identifies which DNS service remains open.